**Q: Who can do what with project tags in Claude Enterprise? I assumed only admins touch them.**

Not only admins. Project tags (beta, Claude Enterprise plans) label projects with codes so that spend can be reported by code, and the permissions split four ways:

- **Creating tags and managing their values:** Primary Owner, Owner, or a custom role with Owner access.
- **Setting a project's tags:** anyone with "Can edit" access to that project. On the new version of projects (beta), only the project's creator can tag it.
- **Viewing spend by tag:** Primary Owner, Owner, or a custom role with both Analytics view and Billing view access.
- **Creating API keys:** the Primary Owner.

A finance colleague who only reads the numbers therefore needs a custom role with those two view permissions, not Owner access.